The Configuration Interaction Audit is the last stage of the attack-surface-analysis pipeline in the Claude Security plugin for Claude Code. At the end it writes `findings/` and `inventory.md` in the layout that `SKILL.md` gives, on local disk only. Its report is delivered as the final message and stands alone. Because nothing follows this stage, it writes no handoff, and that report closes the pipeline.